**Comment and discussion tools in the Smartsheet connector**

The Smartsheet connector for Claude provides separate tool sets for comments and for discussions. Comments are written, edited and removed with `add_comment`, `update_comment` and `delete_comment`. Discussions are started with `create_discussion`, retrieved with `get_discussion`, listed with `list_discussions` and removed with `delete_discussion`. That makes three comment tools and four discussion tools on the connector's page in the Claude marketplace.